Adding up the cost of every thread in a Claude Managed Agents (beta) multiagent session produces a number that doesn't match the session total. Session running time is counted in the session's figure on top of thread usage, and separate rounding of every figure adds a further difference. An application that reports what a session cost should therefore skip the sum and read the authoritative value, the session-level `usage.list_cost`.